**Host caps on MCP tool results, per `build-mcp-app`**

The `build-mcp-app` skill, part of the mcp-server-dev plugin in Anthropic's anthropics/claude-plugins-official repository, includes a reference file on payload budgeting. It states that MCP hosts, meaning the applications that receive a server's tool results, limit how much text a tool result can hold. For claude.ai and Claude Desktop, truncation happens at roughly 150,000 characters. Claude Code's limit is given in a different unit, at about 25k tokens. Both figures are stated as approximate.